Four quarters of total and segment revenue, from `Q[X-3]` to the current `Q[X]`, are set side by side with columns for year-over-year and quarter-over-quarter change. That table, titled Quarterly Revenue Progression, accompanies a single page on why revenue beat or missed, how it divides by segment, geography or product, how it is trending annually and sequentially, and how it compares with guidance when the company gave any. The page is Revenue Analysis, from the earnings-analysis skill's template in Anthropic's anthropics/financial-services repository.